**Q: I just had a long, useful conversation with Claude, full of decisions and action items. How do I get the important parts into XMemo without saving the whole thing?**

Use `distill-session`, one of the skills in the XMemo plugin for Claude. XMemo is a user-owned memory that Claude shares with your other AI tools, and this skill turns an important Claude conversation or work session into concise, retrieval-ready XMemo outcomes. The plugin's marketplace listing gives several uses for it, including summarizing key points, preserving decisions along with their rationale, and extracting TODOs. For your conversation, that covers the decisions, the reasons behind them, and the action items.